A manager at a courier-dispatch platform wants a green "received by Anthropic" badge next to each answered report of flagged messages. The developer's first version turns green as soon as the upload succeeds, which proves only that a file exists.

In Enterprise Frontier Safeguards (beta), these reports are Safety Cases, and the signal to use is the close reason. A value of `responded` confirms that Anthropic has your response. Simply being closed proves less, because Anthropic also closes a case when 7 calendar days pass with no valid response.

Timing depends on how you answered. A response through the Safety Cases API (beta, on select platforms) closes the case at once. A response file closes it when Anthropic reads the file as valid. If a case is still open a day after the file was written, the badge should turn to a warning and someone should troubleshoot.